**Giving each content type its own tone**

An educational video and an entertainment video should not sound alike, so an application that asks Claude for both needs separate instructions for each. The developer writes one specific prompt per category, wording it for the right tone and approach and leaving a placeholder like `[TOPIC]` where the user's subject will go. Once the input has been classified, the matching template is used with that subject. These per-category templates are the specialized prompts of a routing workflow.